# Review comments on an MCP tunnel runbook draft

The draft below covers an MCP tunnel on Claude Platform (research preview) with programmatic access, where the tunnel stack in our network authenticates through Workload Identity Federation.

```
1. Create the tunnel. It is now live.
2. Choose a domain for the tunnel.
3. Record the tunnel ID and the tunnel token.
4. Upload the CA private key to Anthropic.
5. Certificates need no further attention.
```

**Line 1.** Creating the tunnel in the Claude Console establishes no connectivity. Say that it connects once the stack dials in with the tunnel token and a CA certificate has been registered.

**Line 2.** We don't pick the domain. One in the form `abcd1234.tunnel.anthropic.com` is assigned automatically and shown on the detail page. Add where it is used: the proxy's `tunnel_domain`, and the subject alternative name (SAN) of the server certificate.

**Line 3.** The list mixes the two modes. For programmatic access, record the tunnel ID (`tnl_...`), the tunnel domain, the federation rule ID (`fdrl_...`) and the organization ID, a UUID at `platform.claude.com/settings/organization`. The stack fetches the token itself through the Tunnels API. Copying the token and registering a CA certificate by hand belong to deployments without programmatic access.

**Line 4.** Delete this step. The stack generates the CA and server certificate locally and sends Anthropic only the CA's public certificate. The private key remains in our environment.

**Line 5.** Replace it with two duties that stay ours: securing the private keys, and renewing the server certificate ahead of its expiry.